The lifecycle rules on an Amazon S3 Case bucket, where Enterprise Frontier Safeguards (beta) stores Safety Case and Transcript files, must not be edited directly. Two kinds of change cause trouble: leaving the bucket without a required rule, and adding an expiry rule. Either one makes the bucket fail **Test setup** or a later check. To retain Safety Cases, Safety Notices or responses longer than the default, set `ReviewExpiryDays` (CloudFormation) or `review_expiry_days` (Terraform) when deploying the setup file.